On release day, Omar changes his plugin's number to `2.0.0` in the team catalog and runs `claude plugin validate`. It prints a warning about the version. He had forgotten that the plugin's own manifest still says `1.4.0`.

A Claude Code plugin can get a `version` string from two places: its entry in `marketplace.json`, which defines the plugin marketplace, and its own `plugin.json` manifest. When both set `version`, `plugin.json` takes precedence, and `claude plugin validate` warns. In Omar's case the version that counts is still `1.4.0`, whatever the entry says.

To ship the new number, he edits `plugin.json`:

```json
"version": "2.0.0"
```

He also deletes `version` from the marketplace entry. Only `name` and `source` are required there, and with one location left the two values can no longer disagree.